`aws-external-anthropic:CreateInference`, `sts:GetWebIdentityToken` and `sts:TagGetWebIdentityToken` together form the IAM permission to call the API on Claude Platform on AWS. The first action applies to your workspace, and the other two belong to AWS STS. When a request is refused with a 403 `permission_error` naming either STS action, look at which IAM principal the message identifies and grant that principal both STS actions, not only the one that was named. Principals that use an API key need `aws-external-anthropic:CallWithBearerToken` as well.